The Claude Tag API lets an organization on a Claude Enterprise plan create bundles, add credentials and domain entries, and attach bundles to Slack channels from its own systems. It is in beta, and not every organization can make all of these changes. Examples include organizations that use customer-managed encryption keys and organizations that store their data outside the US. To learn which changes your organization can make through the API, ask your Anthropic account team.